Samuel, a site reliability engineer, has spent a year tuning dashboards and alerts for his company's CI/CD platform. He hears that a Model Context Protocol (MCP) server will soon trigger builds, and he worries about rebuilding all of it.

Under the design of SEP-1686, the MCP Tasks proposal created 2025-10-20, that rebuild is unnecessary. Existing monitoring, alerting and observability tools continue to work unchanged, because execution happens almost entirely within the existing workflow-management system. The MCP server is a thin wrapper that exposes the platform's API as tasks, which are durable state machines that a requestor polls by task ID to follow a request and retrieve its result later.

Samuel should note that SEP-1686 is a historical record of the experimental tasks feature in the `2025-11-25` specification and omits later protocol changes. The draft specification moves tasks into the `io.modelcontextprotocol/tasks` extension (SEP-2663).